**The `get_base64_encoded_image` helper**

`get_base64_encoded_image` is a Python helper function defined in the Claude Cookbook document transcription notebook. It takes the path of a local image, opens the file in binary mode (`"rb"`), base64-encodes the bytes, and decodes the result into a UTF-8 string. That string becomes the `data` value of an image block sent to Claude through the Anthropic Python SDK.

```python
import base64

def get_base64_encoded_image(image_path):
    with open(image_path, "rb") as image_file:
        binary_data = image_file.read()
        base_64_encoded_data = base64.b64encode(binary_data)
        base64_string = base_64_encoded_data.decode("utf-8")
        return base64_string
```